Some organizations want Claude Desktop to update only to versions that have already finished rolling out on the `stable` channel and that Anthropic has then marked. Such devices jump over the intermediate releases, and the cost is that they receive fixes later. In third-party (3P) deployments, this behavior comes from setting `releaseChannel` to `staggered`, an option that v3.1623.0 introduced on 2026-10-20.